A long conversation with Claude may grow large again after its first summary. The fix is a second summarization, which folds the previous summary and all the messages that followed it into one new signed block. The older block is then retired, and later requests carry just the most recent one. To get this result in the Claude API, repeat the on-demand compaction request: send `compaction` once more, with the `compact-2026-09-04` beta header.